A student robotics club runs a chat bot that posts an AI roundup on demand. Sometimes the post is only half researched, because the bot publishes whatever the first call returns.

With web search, the Claude Messages API can stop with `pause_turn` when its server-side loop reaches the iteration limit. Sending the assistant content back lets Claude complete the turn. In the Anthropic Python SDK, where `response` is the first reply to the same user message:

```python
if response.stop_reason == "pause_turn":
    continuation = client.messages.create(
        model="claude-opus-5-6",
        max_tokens=4096,
        messages=[
            {"role": "user", "content": "Search for latest AI news"},
            {"role": "assistant", "content": response.content},
        ],
        tools=[{"type": "web_search_20250305", "name": "web_search"}],
    )
```

The `tools` list matches the first request, and no user message follows the assistant message. This pattern sends no container ID; a response that includes a `container` needs its ID sent back. It also does not apply to requests that enable Resumable Messages (beta), which continue with a resumption token.